To combine your own system prompt text with the `snapshot` setting, which controls whether the session reuses the prompt recorded on its first request, use a dictionary with the required keys `type` (`"custom"`) and `prompt`. It otherwise matches a string `system_prompt`, and the text still travels to the Claude Code CLI as an argument, subject to command-line length limits. The Python Agent SDK calls this form `SystemPromptCustom`, available from `claude-agent-sdk` v0.2.153.

```python
from claude_agent_sdk import ClaudeAgentOptions

custom = {
    "type": "custom",
    "prompt": "You are an expert Python developer",
    "snapshot": False,
}
options = ClaudeAgentOptions(system_prompt=custom)
```